**Can I just add the compliance scope to our existing Admin API key?**

*We already automate with an Admin API key. I'd prefer not to manage a second credential for reading claude.ai chats and projects.*

You need the second credential. The scopes `read:compliance_user_data` and `delete:compliance_user_data` are granted only on Compliance Access Keys, which start with `sk-ant-api01-...` and are created in claude.ai. An Admin API key (`sk-ant-admin01-...`) gets 403 Forbidden from the Compliance API chat, file, project and attachment endpoints.

For retrieval, `read:compliance_user_data` is enough. The delete endpoints require `delete:compliance_user_data` in addition to the read scope, so a job that never deletes anything can do without it. These endpoints are open only to Claude Enterprise organizations.